Marcus, a DevOps engineer, is about to share a Claude Code plugin with teammates who use different operating systems and install things in different ways. He can't predict which folder the plugin will land in, yet it must still find its own scripts.

The answer is the `${CLAUDE_PLUGIN_ROOT}` environment variable. The plugin-structure skill in Anthropic's plugin-dev plugin says to use it for all intra-plugin path references, meaning paths from one part of the plugin to another:

```json
{
  "command": "bash ${CLAUDE_PLUGIN_ROOT}/scripts/run.sh"
}
```

The reason is that a plugin's install location varies with the installation method (marketplace, local, npm), operating system conventions and user preferences. Marcus applies the variable to all four kinds of path that the skill names: hook command paths, MCP server command arguments, script execution references and resource file paths.